Claude has just drafted five test items for a virologist who wants to track whether AI is getting better at his work. The list looks tidy and he is tempted to save it untouched, although one item covers an assay his lab dropped years ago.

In Claude Academy's beta course "AI Fluency for Scientists," the step after drafting a personal benchmark is giving Claude feedback. The course suggests imagining that someone you work with proposed the items and asking three questions. Which items don't matter? Which are too easy? Where is "what good looks like," the description of a passing answer, wrong? The virologist tells Claude his answers in the chat, for example that the old assay item is irrelevant and that one passing answer misses a control he would expect, and then looks at what Claude changes.